An inventory tool for a retail chain lets Claude inspect exported sales files from the command line. One day Claude prints an enormous CSV, the application forwards every line, and the request is rejected.

With Claude's bash tool (`bash_20250124`), command output returns to Claude in a `tool_result` block and consumes tokens. The Claude API doesn't truncate tool results, and it rejects an oversized request. The application should therefore cut large outputs down itself to prevent token limit issues. A small Python helper does this:

```python
def truncate_output(output, max_lines=100):
    lines = output.split("\n")
    if len(lines) > max_lines:
        truncated = "\n".join(lines[:max_lines])
        return f"{truncated}\n\n... Output truncated ({len(lines)} total lines) ..."
    return output
```

By default the helper keeps the first 100 lines and appends a note giving the total line count. Output of 100 lines or fewer passes through unchanged. Apply it before placing the output in the `tool_result`.